**Projects in Claude Code**

A project in Claude Code is one conversation in which Claude coordinates parallel cloud sessions on your repositories and reports back. A cloud session is a Claude Code session running on cloud infrastructure. With a project, Claude starts those sessions and keeps track of them for you. Running multiple tasks in parallel consumes proportionately more of the account's rate limits, which cloud sessions share with other Claude and Claude Code usage.